**Q: Someone cleaned up key versions in our Google Cloud KMS keyring, and Claude's key verification now fails. Related?**

It could be. When you use a Google Cloud KMS key for Claude's customer-managed encryption keys (CMEK), the key's primary version must be enabled. A disabled or destroyed key version makes verification fail, so check the state of the primary version.

If the primary version is enabled, look at your organization policies. Domain restricted sharing is an organization policy that blocks the grant to Anthropic's service account, which also fails verification. The fix for that cause is to add an exception to the policy.